**Prerequisites for GitLab access in Claude Tag**

Configuring GitLab access for Claude Tag takes permissions in two places. In the Claude organization, adding a connector requires either the **Owner** role or the **Claude Tag Admin** permission. In GitLab, the setup requires permission to create a user (or a service account, on tiers that offer one) and to add it to the groups or projects that Claude should be able to reach.